**Our Claude API calls return JSON for some tasks and free text for others. How should a small cost eval grade them?**

Use whichever method is cheapest for the workload. Three options cover most cases:

- **Golden answers**: known-good outputs that you diff each result against.
- **A short rubric**: a person scores each output on it.
- **An automated checker**: tests pass, JSON validates, required fields are present.

Your JSON tasks suit a checker, while free text may call for a rubric or golden answers. A model-graded judge is acceptable when nothing cheaper exists, but its calls are API spend too, so get that spend approved along with the rest of the eval.